**Our company is about to accept Anthropic's ZDR terms, and we have a linked Google Cloud project serving many end customers. Who is affected?**

Potentially all of them. On Claude Models on Google Cloud (Google managed), linking a Google Cloud project in Anthropic's Verification Portal can give every end customer in that project zero data retention (ZDR) once your company accepts ZDR terms. The reach is the whole project, which can include end customers who never applied for ZDR. Removing the link isn't a fix you can apply yourself, because a platform can't unlink a project once it's linked. Work out whether project-wide ZDR is the result you want before the terms are accepted, and for any further project, before you link it.